Every so often, a ski resort's chat bot posts an empty message instead of the snow report. Its code grabs the first item in the response content from Claude Sonnet 5.5 and assumes that item is the reply.

A Claude API response is a series of content blocks, each with a type, and on Claude Sonnet 5.5 the first block isn't always text. With adaptive thinking, the response can start with a `thinking` block, and that block's `thinking` field is empty under the default `display: "omitted"`. With `thinking: {"type": "between_tools"}`, the setting that skips up-front thinking, the response can start with a progress-update `thinking` block, which holds a summary of a note about the model's work.

The bot should therefore read the response by block type under either setting. It checks each block's type and takes the snow report from the `text` blocks, wherever they appear.